WebSocket is the protocol that the tunnel client in a Claude Enterprise MCP tunnel uses with `elm.relay.anthropic.com` and `maple.relay.anthropic.com`, and all calls share the connection. A forward proxy that inspects this traffic has to handle the protocol in specific ways:

- Permit the WebSocket upgrade over HTTP/1.1.
- Accept binary messages as large as 128 KiB.
- Relay every binary message, ping, and pong without adding delay.